Priya manages bookings for a wedding photography studio. One client's address shows up as `Dana@Example.com` in a message and as `dana@example.com` in her HubSpot records, and she wonders whether this will produce a second entry for the same person.

The `crm-autopilot` skill in Anthropic's Small Business plugin treats `email` as the primary identifier for looking up and deduplicating HubSpot contacts. According to its reference file, `hubspot-fields.md`, the search on that field is a case-insensitive exact match. Capital letters make no difference, so both spellings of Dana's address find the same contact. The match is still exact in every other respect, which means a different address would not match her record.

When the skill creates a contact, it always sets `email`, so each new record carries the key that later lookups and duplicate checks use.